Two neighboring clusters on a hematologist's plot look distinct, and he wants to know what separates them, both in which genes are expressed and in which chromatin regions are open.

A trained MultiVI model, which learns from RNA and ATAC together, offers a differential test for each modality. The MultiVI reference in the scvi-tools skill of Anthropic's bio-research plugin compares Leiden clusters `"0"` and `"1"` like this:

```python
de_results = model.differential_expression(
    groupby="leiden",
    group1="0",
    group2="1"
)

da_results = model.differential_accessibility(
    groupby="leiden",
    group1="0",
    group2="1"
)
```

The method `differential_expression` covers the RNA side and `differential_accessibility` covers the ATAC side. Both take the same three arguments: `groupby` names the grouping, here the Leiden clustering, while `group1` and `group2` name the two groups. He substitutes the labels of his own two clusters.